A startup coach named Elias runs ideation sessions for early teams. Some arrive unsure what their problem is, others already have a solution they have never questioned, and he wondered whether a Claude plugin could tell these situations apart.

Anthropic's Product Management plugin has a skill called `product-brainstorming` that covers four brainstorming modes: problem exploration, solution ideation, assumption testing and strategy. A team unsure of its problem corresponds to problem exploration, while a team attached to an untested answer corresponds to assumption testing. Beyond the modes, the skill covers PM frameworks, session structure and thinking partner behaviors. The plugin's command for this kind of work is `/brainstorm`, which takes a product idea, problem space or strategic question. Elias can use the plugin in Cowork, its primary home, or in Claude Code.